An agricultural mapping company has two products that show Claude Fable 5.1 detailed field images. One is a back-office analysis system with plenty of infrastructure. The other is a lightweight web widget whose team does not want to operate any extra execution environment. Should both be equipped the same way?

They can take different routes. The back-office system can run Claude Fable 5.1 as an agent with access to a container that holds the raw images or videos. That setup gives the full benefit on complex visual inputs, where the model works best by iteratively analyzing, cropping, and visually verifying. The widget team, for whom a container is too much overhead, can offer only an image-cropping tool, which returns a chosen region cropped and enlarged. The cropping tool alone also helps, though the container is the option that delivers the full benefit.